For half a year, the coaches at an online chess academy have tuned how Claude behaves in their Slack workspace and in the tournament channel. A developer now wants both tracked in Terraform without losing that work.

Claude Tag (Claude in Slack, a beta whose API is open only to Claude Enterprise organizations) offers two safe routes through Anthropic's Terraform provider. The first is to import the channel or workspace: add an `import` block with its Claude Tag ID and let Terraform generate the resource from the stored settings. The second is to write the resource by hand and list in `settings` every setting that should survive.

Skipping both is costly. On a channel or workspace that is already set up, the first `terraform apply` clears any stored setting that `settings` leaves out. Cleared values cannot be restored, and clearing them can turn Claude on or off.